A dog-training advice app marks departed owners as inactive in its own database, but the name and details it registered with Claude Platform for each owner are still there. The developer wants them removed for real from a Python job.

Each registration is a user profile, identified by the `uprof_` ID stored at creation. `DELETE /v1/user_profiles/{id}` removes it, and the Python SDK exposes that call as `client.user_profiles.delete`:

```python
client = anthropic.Anthropic()

deleted = client.user_profiles.delete(profile_id)

print(deleted.id)
```

The client needs credentials for the organization that created the profile. The response repeats the ID, readable as `deleted.id`, and carries `"type": "user_profile_deleted"`.

A delete can't be undone, so the job should confirm that `profile_id` belongs to the departed owner before it makes the call. The app should also stop sending that ID on the owner's requests first.